Diego, a build engineer, watches file changes on a machine that runs Claude Code many times a day with nobody at the keyboard. He noticed that one file in the home directory was written after every single run, even when nothing about the setup differed.

That file is `~/.claude.json`, and Claude Code 2.1.318 improved this behavior. Unattended runs, meaning `claude -p` and SDK apps, stopped rewriting `~/.claude.json` on every run when nothing in it changed. The improvement covers the case where the contents are the same as before. For Diego, the step is to update the machine to 2.1.318 or later and let his existing jobs run as they did.